Your identity, your organization, and the details of your request are all absent from the metadata signature on images, video, and audio that Claude generates in the Claude API's code execution sandbox. What the signature holds is narrower: Anthropic as issuer, a timestamp, and the action text "Claude provided this file at the request of a user and may have created or modified the file contents." This cryptographically signed manifest, embedded in supported formats downloaded through the Files API, is a C2PA Content Credential.